# Mixed request types in one Message Batch

A Message Batch, the group of Messages requests submitted to Claude's Message Batches API, does not have to be uniform. Each request in it is processed independently of the others. As a result, different types of requests can be mixed within a single batch, for example vision requests alongside multi-turn conversations.